**Snippet notes: a Python helper for `tool_call` trace turns**

An eval runner for a Claude app writes one trace per case, in the format that the claude-api skill's eval report reads. A trace is a JSON list of turns, each with a `role` and its text in `content`. This plain Python helper builds the turn that records a tool call.

```python
import json

def tool_call_turn(name, args, thinking=None):
    turn = {"role": "tool_call", "name": name,
            "content": json.dumps(args, indent=2)}
    if thinking:
        turn["thinking"] = thinking
    return turn

trace = [
    {"role": "system", "content": "You are a helpful trading assistant."},
    {"role": "user", "content": "What's AAPL trading at?"},
    tool_call_turn("get_quote", {"symbol": "AAPL"}, "Need the current price."),
    {"role": "tool_result", "content": json.dumps({"price": 187.42})},
    {"role": "assistant", "content": "AAPL is trading at $187.42."},
]
```

**Why `json.dumps(args, indent=2)`.** The `content` of a tool call is the arguments, pretty-printed, as a string. For this call the value is `"{\n  \"symbol\": \"AAPL\"\n}"`.

**Why `thinking` is conditional.** The field is optional. When present, it holds the reasoning that preceded the call.

**Why the list is built in this order.** Turns follow the conversation. A case with a single tool use yields the roles `system`, `user`, `tool_call`, `tool_result` and `assistant`, in that sequence.

**What the helper does not cover.** If the app emits an image, a screenshot or another generated file, save it as a sidecar file and reference it from the trace turn's structured `attachments` slot so that the report can show it inline. Files that serve as inputs use the same slot in a different place: the case's row in `results.jsonl`, the file of per-case scores.